**`autoStop` starts enabled**

`autoStop` in TypeScript (Python: `auto_stop`; Go: `AutoStop`) belongs to the work poller, the SDK helper that claims items from a self-hosted environment's queue in Claude Managed Agents (beta). Its default is `true` (Python: `True`), so each work item receives a stop signal once your loop body finishes with it. Switch it off in two situations. One is a loop that calls `handle_item()`, which posts its own stop. The other is a loop that launches a sandbox for the item and moves on.